Ben reads Python comfortably and is on a train with no development environment set up. He wonders whether he can still take the Claude Academy course "Tool use with the Messages API" during the ride.

He can. The course's code uses the Python SDK, some lessons also show JSON, and being able to read both is enough, since learners write no code on the page. Each fix gets applied to one's own tools afterwards. When Ben is ready to try a technique himself, he needs an API key from a Claude Console account. Computer use, which lets Claude operate a desktop app, additionally takes a desktop in a container and his own code to drive it.